A React Native app is not currently a supported place to run Anthropic's TypeScript and JavaScript library for calling the Claude API via AWS Bedrock. A Jest test suite set to the `"jsdom"` environment is unsupported for now as well; the supported choice is `"node"`, on Jest 28 or greater. Anyone who wants an additional runtime environment can say so by opening or upvoting a GitHub issue. These limits apply to the Anthropic SDK for AWS Bedrock, `@anthropic-ai/bedrock-sdk`.